**Comparing four ways to bring a cheap model into a Claude app**

A cheaper model can enter a Claude-powered app in several roles, and an eval-driven cost search treats them differently. The findings below reflect representative benchmark evals and should be re-measured on the app's own eval.

**As a replacement.** The cheap model takes over the job from the strong one. This is substitution, the route by which cheap tokens pay. It is a model swap, so it gets no shortcut: like a prompt edit or an effort cut, it displaces the current configuration only after passing the quality-band, cost-margin and mechanism gates.

**As a helper.** The cheap model feeds work to a strong lead. Consuming that help costs the lead roughly an order of magnitude in its own tokens, so the arrangement does not pay.

**As a mandated executor with a planner.** Sometimes the model that performs the task is constrained to be cheap, or is not Claude at all. A strong model can still earn its cost here in one specific form: it writes a plan in a single call at the start, and the two models never interact during the run.

**As a weak executor with an advisor.** Advice pays when the executor is genuinely weak, that is, below the lead's tier. There is a floor on this effect, so it cannot be assumed for arbitrarily weak executors.

The last two roles are multi-model topologies. They belong to Step 6, the end of the search order, and need a task-shape preflight before any adoption is considered.